Priya manages operations for a small design agency, and almost everything her colleagues know lives in their shared Notion workspace. When she works with Claude, she keeps copying pages into the chat and pasting the results back by hand. She wants the assistant to see what the team sees.

The Notion connector, listed in the Claude marketplace, addresses this. It connects a Notion workspace to Claude to search, update, and power workflows across tools. According to its listing, an agent connected this way works from the same context as the team and as other agents: it can search the workspace, create and update pages, and save its work back to Notion. Priya adds it with the listing's "Add to Claude" button, which opens in a new tab.